Used to firewall lists where the first matching entry wins, a developer at a university course-catalog site asks how to order the trust entries for one cluster. There is one entry for the advising bot's namespace and another for the syllabus summarizer's, and both services call the Claude API.

Workload Identity Federation has no implicit rule search, so order plays no part. A single federation issuer (the registered identity provider, `fdis_...`) can have many federation rules, one for each team, namespace or permission level. Anthropic evaluates rules by ID: the client names the rule (`fdrl_...`) in the exchange request, and Anthropic verifies that the JWT satisfies that rule's match criteria.

The developer configures the advising bot with its rule ID and the summarizer with its own. If a service names a rule that its JWT does not satisfy, Anthropic does not look for a better one.